Finding exploitable vulnerabilities in web applications and REST APIs is the purpose of a security platform that pairs two functions. One is Dynamic Application Security Testing, abbreviated DAST, done in a white-box-assisted form, and the other is API Discovery. The platform that combines them is NightVision, which has a plugin listed in the Claude plugin marketplace.